Palette, style, and tone are the three qualities of a brand that visuals can be matched against when a user searches for imagery through Claude. The starting point is the user's own brand guidelines, which they share so that fitting options can be found. Brand matching of this kind is one of the key features named in the Claude marketplace listing for the Getty Images MCP server.